The architecture in the Zoom plugin's "Server-to-Server OAuth With Webhooks" guide (a partner-built Claude plugin in Anthropic's knowledge-work-plugins repository) has four steps:

1. The backend periodically requests a Server-to-Server (S2S) access token.
2. The backend calls Zoom REST API endpoints to create or update resources.
3. Zoom calls the webhook endpoint for events, such as meeting, webinar or recording events.
4. The webhook handler verifies authenticity and enqueues asynchronous work.